**Q: We moved our Claude API integration from `web_search_20250305` to `web_search_20260318`. Now there are code execution blocks in the response and a `caller` field we never saw before. Is something misconfigured?**

No, that is dynamic filtering at work. With `web_search_20260209` and later, Claude can write and run code that filters search results before they enter the context window. It is available with Claude 4.6 and later models and Claude Mythos Preview, though not on Microsoft Foundry or Google-managed Claude Models on Google Cloud.

A search made this way adds the code execution tool's result blocks to the response. Every nested pair of `server_tool_use` and `web_search_tool_result` blocks also has a `caller` field, which tells you which code execution call issued that search.